**Our lab is thinking of working through AI Fluency for Scientists together. How is it organized?**

Claude Academy's AI Fluency for Scientists (beta) has six sections, in this order:

1. Lay the groundwork
2. Give AI the context and goals it needs
3. Build good habits for working with AI
4. Learn to work agentically
5. Find the edge of Claude's evolving capabilities
6. Set benchmarks for the progress that matters to you

Each section has a stated outcome. The third, for example, ends with seven habits that get better results from any AI tool, and the sixth ends with your own benchmark for new models. Together the sections hold 40 lessons, about 3 hours of work.